**TypeScript code for downloading a session's output files?**

*My Managed Agents turn has finished and the agent saved results to `/mnt/session/outputs/`. What does the retrieval loop look like?*

List files scoped to the session, skip the ones that can't be downloaded, and download the others by ID:

```ts
for await (const f of client.beta.files.list({
  scope_id: session.id,
  betas: ["managed-agents-2026-04-01"],
})) {
  if (!f.downloadable) continue;
  console.log(f.filename, f.size_bytes);
  const resp = await client.beta.files.download(f.id);
  const text = await resp.text();
}
```

Run it after the turn completes. `scope_id` limits this Files API listing to one Claude Managed Agents session, and `betas` supplies the beta header that the filter requires. Each entry exposes `filename` and `size_bytes`. The code needs `@anthropic-ai/sdk` 0.88.0 or later.